Claude Opus base prices come in three steps, quoted per million tokens (MTok). Claude Opus 5.6 and Opus 5.5 cost $4 for input and $20 for output. Opus 5, Opus 4.8, Opus 4.7, Opus 4.6 and Opus 4.5 cost $5 for input and $25 for output. Opus 4.1 and Opus 4 cost $15 for input and $75 for output, and both are retired except on certain cloud platforms.